A Claude Platform on AWS API key works only when its principal holds three IAM permissions in addition to the `aws-external-anthropic` actions for the API operations it calls. They are `aws-external-anthropic:CallWithBearerToken`, `sts:GetWebIdentityToken` and `sts:TagGetWebIdentityToken`. The first is a route-less action at the authentication layer and doesn't bind to a workspace ARN, so it goes in a statement with `"Resource": "*"`:

```json
{
  "Effect": "Allow",
  "Action": [
    "aws-external-anthropic:ListWorkspaces",
    "aws-external-anthropic:CallWithBearerToken",
    "sts:TagGetWebIdentityToken"
  ],
  "Resource": "*"
}
```

This statement doesn't cover `sts:GetWebIdentityToken`, which the policy must still allow.